The Compliance API is Claude's interface for reading an organization's activity records from a program. In Claude Enterprise, where people use Claude apps such as claude.ai, it additionally reads chats and files. That extra capability is tied to Claude Enterprise. In a Claude Console organization, the kind used for building with the Claude API, a Console Admin API key can read activity records through the Compliance API if the key was created after the Compliance API was turned on.